Since moving to Claude Opus 4.6, a fitness app's coach opens the workout-history tool even when a user only says good morning. The system prompt still carries a line written for an older model that rarely used the tool:

```text
CRITICAL: You MUST use this tool when the user mentions exercise or their day.
```

Claude Opus 4.5 and Claude Opus 4.6 are more responsive to the system prompt than previous models. A prompt designed to reduce undertriggering, meaning too little use of a tool or skill, might now cause overtriggering, meaning too much use. The fix is to soften the aggressive language into normal prompting:

```text
Use this tool when the user asks about past workouts.
```

The developer checks the rest of the app's Claude API system prompt for similar emphasis, since forceful wording about skills can overtrigger on these two models in the same way.